**Isolating Claude Code sessions when the project doesn't use git**

A team whose code lives in a version control system other than git can still isolate parallel Claude Code sessions in worktrees, the separate working directories that keep one session's edits apart from another's. The standard worktree instructions assume git, so this setup takes a different route. What it requires is configuring Claude Code hooks that take the place of the git logic.